**I figured every Claude Code option lived in settings.json. Is that where I pick the diff viewer, start in agent view, or turn Chrome on by default?**

Not for these three. Claude Code keeps a short group of keys in its global config, `~/.claude.json`, rather than in a settings.json file, and all three belong to that group.

- `diffTool` chooses whether Claude's proposed file changes open in the VS Code or JetBrains diff viewer or stay in the terminal.
- `defaultToAgentsView` opens agent view instead of a new conversation when you run `claude` with no arguments.
- `claudeInChromeDefaultEnabled` turns on Chrome integration when a session starts, in the interactive CLI and the VS Code extension.

The global config is a different file from the user settings at `~/.claude/settings.json`.